**How to update tool definitions for an agent loop on the Claude API**

Three tool changes from June 2026 suit agents that make many tool calls. Each starts in the tool definitions of a request.

**Step 1: tell Claude about the code execution time limit.** The code execution tool has a 90-second execution limit for each cell. Version `code_execution_20260521`, released June 11, 2026, states that limit in the tool description, which lets Claude budget cells that run long. Select it as the tool's version; the fragment below shows only that field. No beta header is required.

```json
{"type": "code_execution_20260521"}
```

**Step 2: trim web results from responses.** Move the web search tool to `web_search_20260318` and the web fetch tool to `web_fetch_20260318`. These versions add a parameter named `response_inclusion`, which can drop consumed result blocks from the API response. It is intended for agentic workflows. As with the code execution version, you send no beta header.

**Step 3: cap the advisor.** With the advisor tool, a separate advisor model produces output of its own when it is called. Since June 2, 2026, the tool accepts `max_tokens`, which caps that output for each call. The value goes on the advisor tool's definition, at `tools[].max_tokens`. A cap lowers latency and output token cost, and it fits workloads that don't need full-length advisor responses.

When matching a problem to a step, use step 1 if long cells run into the time limit, step 2 if responses carry web results that were already consumed, and step 3 if advisor replies are longer than the task needs.